Priya is building video lessons for an online tutoring site. Tutors want students to check their camera before joining, see who is present, and record lessons, and she needs to know which of these come ready-made.

The `ui-toolkit/web` reference skill, part of the partner-built Zoom plugin in the anthropics/knowledge-work-plugins repository, lists nine features of the Zoom Video SDK UI Toolkit, a prebuilt video interface library:

| Feature | What it provides |
|---|---|
| `video` | Video layout, send/receive video |
| `audio` | Audio button, send/receive audio |
| `share` | Screen sharing |
| `chat` | In-session messaging |
| `users` | Participant list |
| `settings` | Device selection, virtual background |
| `preview` | Pre-join camera/mic preview |
| `recording` | Cloud recording (paid plan) |
| `leave` | Leave/end session button |

For Priya, `preview` covers the camera check and `users` shows attendance. Recording lessons depends on `recording`, which needs a paid plan. Features are named in the session config:

```javascript
features: ["video", "audio", "share", "chat", "users", "settings"],
```